**Office hours: "Why doesn't my Rust program loop over the response?"**

A student who had finished the Ruby quickstart for the Claude API brought her Rust version to office hours. It looked too short to her.

She pointed at her Ruby ending:

```ruby
message.content.each do |block|
  puts block.text if block.is_a?(Anthropic::Models::TextBlock)
end
```

The tutor explained that a Claude response holds a collection of content blocks, and that this loop prints only the text blocks. Java and PHP do the same job with their own tests:

```java
for (var block : message.content()) {
    block.text().ifPresent(textBlock -> IO.println(textBlock.text()));
}
```

```php
foreach ($message->content as $block) {
    if ($block instanceof TextBlock) {
        echo $block->text . PHP_EOL;
    }
}
```

"So where is the Rust test?" she asked. The tutor said that the Rust quickstart doesn't write one, because the Anthropic Rust SDK puts a `text()` method on the response itself:

```rust
let message = client.messages().create(params).await?;

println!("{}", message.text());
Ok(())
```

Her next question was about `.await?`, which had no counterpart in her Ruby script. It combines two things, the tutor said. `.await` is there because the Rust SDK's Messages call is asynchronous, and `?` is there because the call can fail. Both shape the surrounding function, which is written as `async fn main() -> anthropic::Result<()>` under the `#[tokio::main]` attribute. The `Ok(())` on the last line is the value that the function returns once the answer has been printed.